**Q: I'm new to administering Claude Enterprise. How do I stop Claude from working on files and emails that carry certain Microsoft labels?**

An Owner sets this up with label blocking. The Owner connects the organization's Microsoft Entra tenant in Organization settings and then picks which Microsoft Purview sensitivity labels to block. After that, Claude won't act on files and email that have those labels in the Microsoft 365 connector or in Claude for Excel, PowerPoint, Word, and Outlook. Anthropic warns that label blocking depends on the labels Microsoft reports and doesn't cover all files or surfaces, and it directs admins to the Help Center for the limitations. The feature was generally available for Claude Enterprise as of December 9, 2026.